**Zero data retention as a restricted compliance configuration**

Zero data retention counts as a restricted compliance configuration for the purposes of the Claude Tag API, the beta API through which Claude Enterprise organizations manage Claude's settings in Slack. The effect is on request methods: an organization with zero data retention can't send anything except `GET` or `DELETE`. It is one example of the category, so other restricted compliance configurations carry the same limit.